A developer on a recipe-search product is letting her GitHub Actions deploy job authenticate to Claude Platform. Her first idea is to recognize the job by how the subject string in its token begins.

The tool here is a workload identity federation rule in the Admin API, which decides which GitHub tokens map to a service account. For GitHub Actions, the rule should match on `claims` and avoid `subject_prefix`, because GitHub writes the subject (`sub`) in several formats. This is the `match` argument for `client.beta.organization.federation.rules.create` in the Python SDK (releases from August 26, 2026 on):

```python
match={"audience": "https://api.anthropic.com",
       "claims": {"repository_id": "<repo-id>", "repository_owner_id": "<owner-id>",
                  "ref": "refs/heads/main", "event_name": "push"}}
```

The claims pin the repository, its owner, the branch and the triggering event. Her workflow must also request the audience `https://api.anthropic.com`. Creating the rule takes an `org:admin` OAuth token, since rule endpoints reject API keys.